# Worked example: what a Python agent waits for at startup

A script written with the Python Claude Agent SDK (`claude_agent_sdk`) uses two Model Context Protocol (MCP) servers: a local filesystem server and the Claude Code documentation server over HTTP.

```python
import asyncio
from claude_agent_sdk import query, ClaudeAgentOptions, ResultMessage


async def main():
    options = ClaudeAgentOptions(
        mcp_servers={
            "filesystem": {
                "command": "npx",
                "args": [
                    "-y",
                    "@modelcontextprotocol/server-filesystem",
                    "/Users/me/projects",
                ],
            },
            "claude-code-docs": {
                "type": "http",
                "url": "https://code.claude.com/docs/mcp",
            },
        },
        allowed_tools=["mcp__filesystem__*", "mcp__claude-code-docs__*"],
    )

    async for message in query(prompt="List files in my project", options=options):
        if isinstance(message, ResultMessage) and message.subtype == "success":
            print(message.result)


asyncio.run(main())
```

The `filesystem` entry starts a process from `command` and `args`. Its last argument should be changed to the session's working directory, and the path must exist or the server cannot start. The `claude-code-docs` entry needs only a `type` of `http` and a `url`. Output comes from the `ResultMessage` with subtype `"success"`.

**Scenario A: the documentation server's tool list is cached.** The first turn spends no time on that server, because an HTTP or SSE server with a cached tool list lets the turn begin with the cached tools. The filesystem server still holds the turn until it connects or fails.

**Scenario B: a third server, started as a local process, provides the `permissionPromptToolName` tool.** The first turn waits for it for as long as `MCP_TIMEOUT` allows, which is 30 seconds unless the value was changed.

**Scenario C: that third server runs over HTTP or SSE and has a cached tool list.** The cache rule takes priority over the permission rule, so the first turn does not wait for it.